**`not_found_error` and `NotFoundError`**

`not_found_error` is the HTTP 404 error that Claude Models on Google Cloud (Anthropic managed) returns when a request names a model your Anthropic organization doesn't have access to. The `AnthropicGoogleCloud` Python SDK client raises it as `NotFoundError`. A model ID that doesn't exist produces the same error, so the first thing to inspect is the `model` value passed to `client.messages.create`.